`/usage`, `/stats`, and `/insights` are usage reports in the Claude Code terminal. In a Claude Enterprise organization that has applied the HIPAA configuration, the setting that brings local Claude Code and Cowork sessions under Anthropic's Business Associate Agreement (BAA), all three are available without Owner action and are covered under the BAA. Claude Code usage analytics is a separate feature, and it is not available while the configuration is applied.

```
/usage
/stats
/insights
```